**Why does my output read like a telegram on Claude Fable 5.2?**

*My old system prompt has a strict cap on words per sentence. I figured models treat that as a loose suggestion, but now the writing is all staccato.*

Claude Fable 5.2 doesn't treat it loosely. This model sticks closely to style rules, so a rigid ceiling on sentence length can leave its prose choppy. The effect can appear with nothing changed in your code, simply from reusing the prompt. Your cap is the first thing to examine: decide whether you really need a hard limit. More broadly, go through prompts and harnesses written for earlier models and look at each style rule on the assumption that Claude Fable 5.2 will follow it closely.